An infrastructure engineer at a university inherited a gateway that accepts traces at `/ingest/spans`. He is considering a rewrite rule, because the Claude API normally appends `/v1/traces` to the address it's given.

No rewrite is needed. A telemetry destination, the OpenTelemetry endpoint registered with `POST /v1/organizations/telemetry_destinations`, accepts `traces.endpoint_url`, the full URL for a collector that takes traces on a path other than `/v1/traces`. The API posts to it exactly as given and appends nothing.

```json
{
  "endpoint_url": "https://gateway.example.com",
  "workspaces": {"type": "all"},
  "traces": {"endpoint_url": "https://gateway.example.com/ingest/spans"}
}
```

Any path is allowed, but the other rules of the destination's `endpoint_url` apply: `https`, a hostname and not an IP address, port 443 if given, and no query string, fragment, or username and password. It must share that URL's scheme, host and port, and is at most 2,048 characters.